**Q: Which data providers does the initiating-coverage template credit under its two valuation comparison tables?**

Each table names a different provider. In the equity research report template of the initiating-coverage skill, in Anthropic's anthropics/financial-services repository, the trading comparables table credits FactSet, while the precedent transactions table credits Capital IQ. Both also cite company filings and the estimates of the firm writing the report, whose name replaces the bracketed placeholder.

The line under the trading comparables table is:

```
Source: FactSet, company filings, [Firm Name] estimates.
```

The line under the precedent transactions table is:

```
Source: Capital IQ, company filings, [Firm Name] estimates.
```